The clock is running in an escape room, and the hint-giving character on the wall screen has to answer right away. Over a long game its conversation grows, but a pause to condense the history would eat into the players' time.

Compaction on demand, a beta feature of the Claude API (header `compact-2026-09-04`, top-level `compaction` parameter), can run in the background. The app sends the summary request while play continues and swaps the returned block in when it arrives. Background compaction can be combined with keeping recent turns, so the latest hints stay word for word.

Compaction at a token threshold cannot do this, because it runs inside the request that reaches the threshold.

If the app sends thinking blocks back on a model with preserved thinking, background compaction brings conditions for keeping that thinking valid.